Requests that name `claude-opus-5-6`, `claude-opus-5-5`, or `claude-opus-5` can have their tool calls executed by an Anthropic SDK. So can those naming `claude-sonnet-5-6`, `claude-sonnet-5-5`, `claude-sonnet-5`, or `claude-haiku-5-5`. The list continues with `claude-fable-5-2`, `claude-fable-5-1`, `claude-fable-5`, `claude-mythos-5-2`, `claude-mythos-5-1`, `claude-mythos-5`, and `claude-mythos-preview`. These models, along with several from the Claude 4 generation, are supported by the tool runner, the beta SDK feature that handles the agentic loop.